Nadia, a legal-tech developer, has run a batch of summary tests on sublease agreements and now wants the numbers in a notebook instead of scrolling through a terminal. The Claude Cookbook guide "Summarization with Claude" (published August 7, 2024) shows this step in Python. After an evaluation with Promptfoo, an open source LLM evaluation toolkit, it reads the results into a pandas DataFrame:

```python
import pandas as pd

df = pd.read_csv("data/results.csv")
```

She should know what is in that file before drawing conclusions. The checked-in `data/results.csv` is a recorded run that compared two older models, Claude 3.5 Sonnet and Claude 3 Haiku. Loading it as shipped shows that earlier comparison, not her own test. For an interactive look at results she has created, she can also run `npx promptfoo@latest view`.